**Q: I'm nervous about launching a survey in Claude. People run long jobs in Cowork, and the last thing I want is a popup breaking in halfway through. How does it show up?**

A running task is never interrupted by a survey. Once a survey is live, people in its audience get a small card at a natural pause. In Cowork, that pause falls between tasks. In chat, the card comes after a reply. Someone in the middle of a long Cowork job won't see the card while that task is still going. Surveys are a beta feature for Claude Enterprise plans, and organizations that use customer-managed encryption keys (CMEK) can't run them during the beta.